**Timeline: what happens to credentials while a federated Python pod runs**

This walkthrough follows a pod in a self-managed Kubernetes cluster that reaches the Claude API by Workload Identity Federation (WIF), where a cluster-signed JWT is exchanged for an Anthropic access token. It assumes the WIF environment variables are set in the pod spec.

**At startup.** The `serviceAccountToken` projection writes a JWT to the mount path. The application builds its client with an empty argument list, and the Anthropic Python SDK takes the federation settings from the environment:

```python
import anthropic

client = anthropic.Anthropic()

message = client.messages.create(
    model="claude-opus-5-6",
    max_tokens=1024,
    messages=[{"role": "user", "content": "Hello, Claude"}],
)
print(next(block.text for block in message.content if block.type == "text"))
```

The `next(...)` expression selects the first text block of the reply.

**At an exchange.** Success is recognizable from two fields in the response: `access_token`, whose value opens with `sk-ant-oat01-`, and `expires_in`, a number of seconds.

**As time passes.** Kubernetes rotates the projected JWT before `expirationSeconds` elapses. The SDK reads the file named in `ANTHROPIC_IDENTITY_TOKEN_FILE` from disk at every exchange, and it refreshes the Anthropic access token automatically. The application contains no refresh code.

**When the cluster's signing key rotates.** This is rare and typically happens only during cluster upgrades. An issuer registered in `inline` mode holds a pasted copy of the cluster's JWKS (its token-validation keys), and exchanges fail with a signature error until that copy is updated. JWKS key mismatches are the leading Kubernetes-side cause of failed exchanges. Run `kubectl get --raw /openid/v1/jwks` and put the fresh keys on the federation issuer.